A resource of type `github_repository`, included when you create a session in self-hosted Claude Managed Agents, makes the session start with that repository cloned in its sandbox. It carries the repository's HTTPS URL and an access token. The type is the same for any Git host, but the host must be one that your server allows. Look at who can commit before you attach the repository: any committer can instruct the agent through the skills in its `.claude/skills` directory.